**I put a friendly note in `permissionDecisionReason` on my Claude Code PreModelSwitch hook and nobody ever sees it. What's going on?**

Your hook is probably returning `"allow"`, and Claude Code ignores `permissionDecisionReason` for that decision. Where the text ends up depends on the `permissionDecision` value in `hookSpecificOutput`. With `"deny"`, the user sees it as the explanation for the blocked model switch, or, if the switch came from a `set_model` request, it is returned as the error. With `"ask"`, it appears in the confirmation prompt.

To show a note while still letting the switch through, return a `systemMessage`, which Claude Code displays whatever the decision. PreModelSwitch hooks require Claude Code v2.1.251 or later.